A developer at a yoga studio wants the studio's Windows class app to change its screen when a member gets into a class, leaves it, hits an error, or has to enter a password.

These moments map to the session callbacks of `IZoomVideoSDKDelegate`, the C++ event interface of the Zoom Video SDK for Windows. The Windows API reference in the Zoom plugin of Anthropic's knowledge-work-plugins repository lists six declarations. `onSessionLeave` appears twice, once with no arguments and once with a leave reason; both overloads are pure virtual, so both need a body. `onError` supplies an error code and an integer detail code. The two password callbacks each receive an `IZoomVideoSDKPasswordHandler*`.

```cpp
virtual void onSessionJoin() = 0;
virtual void onSessionLeave() = 0;
virtual void onSessionLeave(ZoomVideoSDKSessionLeaveReason eReason) = 0;
virtual void onError(ZoomVideoSDKErrors errorCode, int detailErrorCode) = 0;
virtual void onSessionNeedPassword(IZoomVideoSDKPasswordHandler* handler) = 0;
virtual void onSessionPasswordWrong(IZoomVideoSDKPasswordHandler* handler) = 0;
```